The Anthropic Sandbox Runtime (srt) README advises preferring a non-root caller on Linux where there is the choice. A non-root caller's command holds no capabilities at all. Under the seccomp isolation layer, a root caller's command still holds a full capability set inside the helper's nested user namespace, which is identity-mapped to uid 0. There the filesystem policy is held by the helper's namespaces filter, not by the command's capabilities.